**Scripting a flag-taking server with the MCP Inspector CLI**

Suppose an MCP server must start as `node build/index.js --config /etc/myserver.conf --verbose` and you want to list its tools from a script. By default, the MCP Inspector CLI ends the target at the first dash-prefixed argument, so the server's flags would be left out of the command. Writing the full server command, then a bare `--`, then the Inspector's options solves this:

```bash
mcp-inspector --cli node build/index.js --config /etc/myserver.conf --verbose -- --method tools/list
```

Habits from the web and TUI clients do not carry over, because those clients give the arguments after `--` to the server.